**Expiry alerts for every host of a Claude Enterprise MCP tunnel**

An expiry alert belongs on each Docker Compose host that serves an MCP tunnel, watching that host's certificate expiry date. An added host holds a copy of the first host's server certificate, and requests fail when a copy expires. With a setup-issued certificate only the first host renews, so a copy stays old until the new files are copied over.